**Top-level `system` is not a home for mid-conversation system messages**

The top-level `system` field of a Claude API request must not receive a `role: "system"` message that a caller placed in the middle of a conversation. Moving the message there invalidates every preserved `thinking` block in that conversation. A library, proxy or gateway should forward such a message at its original position. Mid-conversation system messages that stay in place and are replayed verbatim do not trip the prefix check, which tests that history before a block is unchanged.